Cowork in Claude Desktop is what Anthropic calls Cowork (local mode), because the session runs on the member's own computer. For a Claude Enterprise organization with the HIPAA configuration applied, it is covered under the Business Associate Agreement (BAA) with Anthropic, so members can use it to process protected health information. It is off by default, and members get it after an Owner turns it on in **Organization settings > Cowork**.